**Q: I assume everyone on our rotation has to link their own tool accounts before the claude-tag-oncall plugin can investigate anything. Correct?**

No. According to the claude-tag-oncall README, Claude's tool access comes from agent connectors. These are connections that a workspace admin sets up once for Claude, under Claude's own identity rather than any responder's. For that reason they work in every channel and every session, whoever happens to be on duty. A missing connection doesn't stop the work either: when a tool isn't connected, Claude works from what the people present can paste, export, or link, such as a pasted error message or a link someone shares in the Slack thread.